**Q: The rollup rule JSON I get back from TRES Finance is snake_case, so tres-rollup-review sends its GraphQL variables in snake_case too, right?**

No. The tres-rollup-review skill in the TRES Finance plugin for Claude Code requires camelCase for all variable keys and nested input fields, never snake_case. The mismatch you noticed is real: a rule's JSON as stored or returned uses snake_case, with names like `balance_factor` and `min_amount`, while the matching input keys are `balanceFactor` and `minAmount`.

The skill requires the TRES Finance MCP connector, and all of its GraphQL runs through that connector's `execute` tool. So a rule you read back from TRES and a rule you pass in as a variable use different casing.